# Questions and answers: Claude Code voice dictation beyond the main prompt

Voice dictation converts speech into prompt text in Claude Code and is enabled with `/voice`. Hold mode records while a key, `Space` by default, is held. Tap mode starts on one tap and sends on the next.

**Can I dictate to a background session?**
Yes, in hold mode. Open agent view, focus either the dispatch input or a peek-panel reply, and hold your push-to-talk key while you speak.

**I pressed `Space` in the transcript viewer and it scrolled. Why?**
`Space` triggers dictation only in places where it would otherwise type into the prompt, and in the transcript viewer it pages through the conversation. To dictate from there in hold mode, rebind the dictation key to a modifier combination like `meta+k`.

**Does vim mode interfere?**
Outside INSERT, `Space` is a vim command and will not start a recording. The same rebinding lets you dictate without entering INSERT.

**Does the VS Code extension support dictation?**
It does, and like the CLI it requires a claude.ai account.

**What about a Dev Container or a Codespace?**
Neither works. Dictation is unavailable in VS Code Remote sessions, which include SSH, Dev Containers, and Codespaces. The extension runs on the remote host in those sessions, and your microphone stays on the local machine.

**Will frequent dictation use up my limits?**
Transcription spends no Claude messages or tokens, and it is not counted toward the limits shown in `/usage`.